# Four questions for a rejected IP allowlist call

When `GET` or `POST /v1/organizations/ip_allowlist` on the Claude Admin API (beta) is rejected, note the status and any code in `error.details.error_code`; related fields sit beside it in `error.details`.

**1. Is the organization served?** Organizations managed by a cloud platform get 403 or 404, because the endpoints aren't available there. An unsupported type, such as an organization no longer on Claude Enterprise, gets 400 `organization_type_not_supported`. Individual Claude Console accounts and organizations that can't use the endpoints get 404. With 403 `ip_allowlist_changes_disabled`, Anthropic sets the list: it is readable but not replaceable, so contact Anthropic support.

**2. Is the request complete and the credential right?**

| Status | Possible causes |
| --- | --- |
| 401 | Credential absent, invalid, scoped to a workspace, or created for a parent organization and not in one of its organizations |
| 403 | Enterprise Admin API key without the scope, or a linked account whose role can't manage the allowlist |
| 404 | No `anthropic-beta: admin-ip-allowlist-2026-10-22` header, access token without `org:admin`, or a credential that doesn't match the organization type |

**3. Where did the call originate?** A Claude sandbox with restricted network access yields 403 `sandbox_egress_restricted`; send the request from outside the sandbox. While the allowlist is on, an unlisted address yields 403 `ip_not_in_allowed_range`. Use a listed address, or try later if its range was just added.

**4. Does the new list keep you in?** While the allowlist is on, omitting your own address returns 400 `ip_allowlist_would_lock_out`; add a range that covers the address in `current_ip`. Submitting no ranges returns 400 `ip_allowlist_cannot_remove_last_range`; keep one, or have an admin or owner turn the allowlist off in settings first.